**Prompt caching when `tool_choice` changes**

Prompt caching on the Claude API treats parts of a request differently when `tool_choice`, the parameter that controls whether Claude calls tools, differs from one request to the next. The cached messages are invalidated. The tool definitions and the system prompt stay cached. The rule applies under each SDK spelling of the parameter: `toolChoice` in Java and PHP, and `ToolChoice` in C# and Go.